Derek administers laptops for a marketing agency's web team. He added the agency's plugin catalog to the approved list in Claude Code's managed settings and expected it to appear for everyone. It showed up on no machine.

The approved list, `strictKnownMarketplaces`, only says which marketplace (plugin catalog) sources are permitted. It registers nothing. Registration is the job of an `extraKnownMarketplaces` entry, so Derek needs both keys:

```json
{
  "strictKnownMarketplaces": [
    { "source": "github", "repo": "your-org/your-marketplace" }
  ],
  "extraKnownMarketplaces": {
    "your-marketplace": {
      "source": { "source": "github", "repo": "your-org/your-marketplace" }
    }
  }
}
```

The dependency also runs the other way. The `extraKnownMarketplaces` entry must itself pass the allowlist, because Claude Code refuses to register a managed marketplace whose source the allowlist doesn't match. For a `github` source, `repo`, `ref` and `path` must all match or be absent on both sides.